Nothing in a parcel-routing repository is called an "eval", so its developer answers "none" when asked how quality is measured before a Claude API cost audit. Yet the service already checks whether each address that Claude extracts matches a deliverable location.

That counts. The quality bar in a cost audit, the check that separates real savings from regressions, can be any of three things: the project's eval, its test suite, or outcome checks for its LLM calls. The address check is an outcome check for the extraction calls, though it validates only the traffic class (workload) it covers.

A project that truly has none of the three is not stuck permanently. Its tradeoff levers, meaning budgets, effort, model choice and multi-model architectures, are marked "needs an eval before applying", and building a minimal eval unblocks them. Free wins such as prompt caching can be proposed meanwhile.